**Q: srt's tlsTerminate used to run on a per-tunnel listener. What might my filter callback or my clients notice now?**

On a supported runtime (Node, or Bun 1.4 or later), Anthropic Sandbox Runtime (srt) shows several observable differences, including these three. The server name passed to `filterRequest` as `sni` is lower-cased. An upload is cut once it has not moved for 300 to 360 s, whereas earlier it was cut 300 s after it began. Under Bun, an HTTP/1.1 request inside a tunnel that lacks a `Host` header is answered `400`, as Node's parser already does.